Every Monday, someone at a veterinary clinic chain clicks through an old desktop inventory program to tally vaccine stock. The chain's developer reaches Claude through Amazon Bedrock and wants Claude to do the clicking, ideally with Claude Sonnet 5.6.

The computer toolset in the Python or TypeScript SDK fits the task. Claude receives screenshots and works the mouse and keyboard through a desktop driver that the developer supplies. The model choice has to change, though. On Amazon Bedrock, the browser and computer use SDK toolsets are in beta through the Messages API for ten models: Claude Fable 5.1 and 5, Claude Mythos 5.1 and 5, Claude Opus 5.5, 5 and 4.8, Claude Sonnet 5.5 and 5, and Claude Haiku 5.5.

Claude Sonnet 5.6 is missing from the Bedrock list, as are Claude Fable 5.2, Claude Mythos 5.2 and Claude Opus 5.6. To stay with Sonnet, the developer picks Claude Sonnet 5.5.